Token Weather, a Claude Code mod in anthropics/claude-code-playground, began as one of ten mod ideas that Claude wrote. The pitch said it would answer "why did Claude forget that?" at a glance. The build prompt picked it and two other ideas by number: "implement 1,2,7. give me zips for them. test them in claude code and get me screenshots of what they look like when used". The transcript of the build was not shared, because the build ran in an internal workspace.